**The `session_id` field on result messages**

`session_id` is a field on the result message of a Claude Agent SDK run. The message type is `ResultMessage` in Python and `SDKResultMessage` in TypeScript. The field identifies the session, meaning the stored conversation history, and it appears on every result, successful or not. Both resume (returning to a specific session) and fork (copying a session's history into a new one) require this ID.

```python
if isinstance(message, ResultMessage):
    session_id = message.session_id
```